Klue's MCP (Model Context Protocol) connector supports PMMs, or product marketing managers, in addition to sellers, according to the Klue listing in the Claude marketplace. The listing names three things they can do with it. They can analyze win-loss patterns and competitive signals, they can research voice of buyer, and they can directly update content in Klue via Claude.